During every outage, an on-call engineer named Tunde screenshots Datadog graphs and pastes them into Slack so that Claude has something to reason about. He would rather Claude look at the monitoring system itself.

A Claude Tag connector replaces that workaround. A connector gives Claude its own credential for one of the organization's tools, for example a Datadog API key or a warehouse service account, so that Claude can act in that tool from Slack channels. Tunde asks an admin with the Owner role or the Claude Tag Admin permission to add it in **Organization settings > Claude Tag**, under **Claude's access**. The key should come from a dedicated Datadog service account rather than Tunde's login, because anyone in a channel where the connector applies can use it through Claude.